# Decision guide: how should the MCP Inspector identify itself to your authorization server?

When the MCP Inspector tests an OAuth-protected Model Context Protocol (MCP) server, it acts as an OAuth client, so the authorization server needs to know who it is. Either way, the login ends at the Inspector's redirect URI, which defaults to `http://127.0.0.1:6276/oauth/callback`. The `--callback-url` flag replaces it, but only with another loopback address.

**Host a client metadata document if you want a URL as the client ID.** Pass its address with `--client-metadata-url`. The document must list the redirect URI in `redirect_uris`, and the authorization server must be able to fetch it. An excerpt:

```json
{
  "client_id": "https://app.example.com/oauth/client-metadata.json",
  "redirect_uris": ["http://127.0.0.1:6276/oauth/callback"]
}
```

The `client_id` has to be identical to the document's own URL, trailing slash included. Authorization servers should accept any port for a loopback IP address, but some compare the port as well. If the client ID is rejected, check two things: whether the authorization server can reach that URL from its own network, and whether its list of trusted client domains, if it keeps one, contains the URL's host.

**Use a pre-registered client if one exists.** Register the redirect URI at the authorization server and pass `--client-id` in place of `--client-metadata-url`. Add `--client-secret` when the client has a secret.

**Decide separately what to do about Dynamic Client Registration (DCR).** An authorization server that supports DCR with an open `registration_endpoint` lets anyone register a client. Turn DCR off when your clients don't depend on it. When they do, limit registration with controls such as trusted hosts and rate limits.